Owen, a talent lead, just finished defining a role with Claude Cowork. Along the way he added intake questions of his own and corrected how levels were described. He keeps those corrections in a notes file and expects to paste them in again next time.

He doesn't need the notes file. A plugin skill in Cowork, such as `/recruiting-pipeline` from the Human Resources plugin, is a starting point that he can customize with his own practices and expertise. He can also save the work from the current task as a skill of his own. One prompt covers both routes:

```
Make what we've done in this task so far into a skill, or edit the /recruiting-pipeline skill with my feedback.
```

It takes a few minutes of conversation, and from then on the skill runs with Owen's standards.